Priya maintains a Python service and has Claude Code run a formatter after every file it writes. She often types a correction while a tool is still working and sends it with `Ctrl+Enter`, and she wants to know whether the formatter still gets its turn.

Her formatter is a `PostToolUse` hook, a handler that Claude Code runs right after a tool completes. From v2.1.319, when `Ctrl+Enter` ends the turn while a tool is running and that tool goes on to finish, the `PostToolUse` hooks run on its result with 10 seconds to complete.

In some cases, though, `Ctrl+Enter` acts like `Esc` for these hooks and cancels them at once. One example is when Priya has queued a `!` command ahead of her messages. Another is when background tasks are disabled, for instance with `CLAUDE_CODE_DISABLE_BACKGROUND_TASKS`.